**`is_error: true` and the browser use halt rule**

`is_error: true` marks a failed call in a `tool_result` for the Claude API's browser use tool (`browser_toolset_20260801`). The block that failed gets this flag plus a text description of the problem. The halt rule then covers the rest of the turn: skip every later block and answer each with `is_error: true` and the exact text `Not executed: an earlier action in this turn failed.` Skipping is needed because the model, such as `claude-opus-5-6`, planned those calls assuming the earlier actions succeeded.